During code review at a veterinary software company, a team lead spots two things in the service that gives Claude appointment tools. The hosting platform has been pointed at the main endpoint to see whether the service is alive, and an upstream API key is typed into the code.

The deployment checklist for remote streamable-HTTP MCP servers, in the `build-mcp-server` skill of Anthropic's `mcp-server-dev` plugin, addresses both. A server should expose a health check endpoint separate from `/mcp`, the route that handles MCP requests, because hosts poll it. Secrets should come from environment variables and never be hardcoded.

The lead asks for two changes before deployment: add a dedicated health check route and point the host at that, and move the key out of the code into an environment variable.